Parsers for the Compliance API's Security posture response need a fallback, because values can be added to the field that explains `null` attestation comments. Treat an unrecognized one as `unavailable`: comments could not be read this time, a later request might work, and some causes persist until the customer acts. The schema also defines `requires_organization_key` (a key not created in the organization, such as a parent's; all comments `null`; retrying is useless) and `available` (comments read; `null` means none, or saved moments ago). The field is `comments_status`, and the endpoint returns only `not_enabled` or `not_permitted` in it.